When two groups have skewed metrics or ordinal data, so that the data is not normal, the recommended comparison is the Mann-Whitney U test. With three or more segments or variants whose means must be compared, the recommendation is ANOVA. A question about whether two categorical variables are associated points to the chi-squared test. The statistical-analysis skill in the Data Analyst plugin (anthropics/knowledge-work-plugins) supplies these recommendations to Claude.